The listener-creator skill in Anthropic's Email Agent Demo tells Claude to default to `context.callAgent()`, the AI analysis method, for decisions such as whether an email is urgent. According to the skill, this gives better accuracy and adaptability than hard-coded keyword lists, which it calls brittle and prone to false positives. It marks this pattern as one to avoid:

```typescript
// const isUrgent = subject.includes("urgent") || subject.includes("asap");
```